A `400` from a Claude API request that lists user profiles with `enforcement_status[]=banned` can trace back to an old beta value. The same cause makes profile responses arrive without `enforcement_status` or `enforcement_actions`, the fields that describe restrictions and bans. Inspect the `anthropic-beta` header, and if it has `user-profiles-2026-09-04` or any user profiles beta older than that one, drop that beta.